Sending `shift+a` produces a plain `a`, because a letter under a held shift is among the things Anthropic's sample VNC driver leaves out. Chords like `ctrl+s` are accepted by its `key` tool, as are single characters and names like `Return` and `Page_Up`. For mouse input, omitting the coordinate makes a click land at the pointer's last position, and modifiers placed in the click's `text` stay pressed while it happens. These keyboard and click rules belong to the example driver of the Computer Toolset Quickstart.